**An unsupported limit survives as description text**

Claude can still read about a numeric or length limit that structured outputs doesn't support as a schema constraint. With most SDK helpers (Java excepted), a score field declared with `minimum: 100` loses that keyword, goes out as an ordinary integer, and has `{minimum: 100}` added to its description. `maximum`, `minLength` and `maxLength` are further examples of constraints treated this way. The process is called SDK transformation.